**Q: The patent asserted against us has letters in front of the number. Does the ip-legal infringement triage care about that?**

Yes, it is the first check in patent mode. The infringement-triage skill in Anthropic's claude-for-legal ip-legal plugin tells Claude to look at the asserted patent's number and branch on a `D`, `RE` or `PP` prefix. `D` marks a design patent, which has its own test. `RE` marks a reissue patent, which is treated as the utility patent it reissued, with reissue-specific defenses flagged: intervening rights under §252, the recapture rule, and the original-patent requirement. `PP` marks a plant patent, a separate regime under 35 U.S.C. §161 for asexually reproduced plant varieties. The skill does not analyze plant patents and routes them to plant-patent counsel.